**Raising effort for one hard turn while keeping the cache**

Suppose a Claude API conversation has been running at low effort and a harder question arrives. Editing the top-level `output_config.effort` would discard the cached messages, so leave it at `"low"` and add a system message ahead of the hard question instead. This Python sketch builds the message list and the extra request arguments:

```python
history.append({"role": "system", "content": [], "output_config": {"effort": "high"}})
history.append({"role": "user", "content": hard_question})
extra = {
    "betas": ["mid-conversation-output-config-2026-07-01"],
    "output_config": {"effort": "low"},
}
```

That pattern is per-message effort, a beta feature for Claude 5.5 models using adaptive thinking. Haiku 5.5 with thinking off and Sonnet 5.5 with `between_tools` don't support it.